Claude Sonnet 5.5 at `medium` effort scored 62.7% on Anthropic's internal agentic-coding benchmark, for $0.16 USD per attempt. That setting is below the model's default, `high`. Relative to the default, the score was about 15 points lower and each attempt cost about 48% as much. The model ran alone, with one attempt for each of the 370 repository tasks.